Payment intents get one tool and subscriptions get three when Claude is connected to Chargebee billing data. The lone payment intent tool is `payment_intent_lookup-retrieve_payment_intent_tool`. On the subscription side there are two listing tools, `subscription_lookup-list_subscriptions_tool` and `subscription_lookup-list_subscriptions_for_customer_tool`, along with `subscription_lookup-retrieve_subscription_tool` for retrieval. These four are part of the Chargebee plugin in the Claude marketplace.